A practice administrator already uses Claude Code and wants to add Anthropic's healthcare skills so she can try the contract questions. The Claude for Healthcare plugin, which is experimental, installs with two commands typed in Claude Code. The first adds the marketplace and the second installs the plugin from it:

```
/plugin marketplace add anthropics/healthcare
/plugin install healthcare@healthcare
```

The repeated word is not a typo, since the form is plugin-name @ marketplace-name. Her colleague in another office was instead given a tarball by the plugin's maintainers. Anyone who received a tarball or repo path points the marketplace command at that folder, using the absolute path of the folder that contains `.claude-plugin`:

```
/plugin marketplace add /absolute/path/to/folder-containing-.claude-plugin
```